A `stop_reason` of `"pause_turn"` tells a manual streaming tool loop on the Claude API that a server-side tool has hit its iteration limit. The work continues once the paused content is sent back. In Python, the loop appends `response.content` to `messages` as an assistant message and goes around again, which re-sends the request with the longer history.

```python
if response.stop_reason == "pause_turn":
    messages.append({"role": "assistant", "content": response.content})
    continue
```